**Troubleshooting Claude Code security reviews**

**"I'm not sure my account includes security reviews."**
Claude Code's automated security review features are open to all Claude Code users. Pro, Max, and Ultra subscribers on individual paid plans have them. So do individual users and enterprises with pay-as-you-go API Console accounts.

**"I want to try `/security-review`, but my installation may be old."**
Getting started with the command calls for the latest version of Claude Code. Normally Claude Code keeps itself up to date automatically. To update manually, run this in a terminal:

```
claude update
```

Then start Claude Code in your project directory and run `/security-review`.

**"The `/security-review` command doesn't quite fit my project."**
The command, which performs an on-demand security check in a Claude Code session, can be customized for specific needs. Look in the `anthropics/claude-code-security-review` repository on GitHub for its configuration options.

**"The GitHub action flags things on our pull requests that aren't real problems."**
The security review GitHub action, which reviews pull requests automatically when they are opened, applies filtering rules to cut down on false positives, and you can customize those rules. You can also set rules specific to your codebase and change the sensitivity level for different vulnerability types, so that the action lines up with your team's security policies.